**Session recap and `CLAUDE_CODE_ENABLE_AWAY_SUMMARY=0`**

Session recap, the Claude Code feature that provides context when a user returns to a session, was enabled for users with telemetry disabled in version 2.1.110 (April 15, 2026). That group covered Bedrock, Vertex, Foundry, and setups using `DISABLE_TELEMETRY`. Opting out was possible through `/config` or with an environment variable:

```bash
CLAUDE_CODE_ENABLE_AWAY_SUMMARY=0
```